**Where does the AWS region go when I create a Bedrock Mantle client for Claude in Rust? I want `us-east-1` set in code.**

It goes on the client builder, through `.region(...)`. First turn on the `bedrock` Cargo feature of the Claude API Rust SDK (beta) with `cargo add anthropic --features bedrock`. Then build the client from the `bedrock_mantle` module:

```rust
let client = anthropic::platforms::bedrock_mantle::ClientBuilder::from_env()
    .region("us-east-1")
    .build()?;
```

`ClientBuilder::from_env()` finds your default AWS credentials, `.region("us-east-1")` selects the region, and `.build()?` produces the client or passes its error up.

Check your model before you commit to this module. Models served only on `bedrock-runtime`, such as Claude Opus 5.6, don't use the `bedrock_mantle` client. They need the SDK's `bedrock` module.